One backend role serves two workspaces at a comic-book marketplace: a storefront chat and an overnight cataloging job. The developer wants to stop uploads and bulk submissions in the storefront while cataloging keeps running.

On Claude Platform on AWS, the feature-lockdown IAM statement, useful for workspaces that handle Zero Data Retention (ZDR) data, names a single workspace by ARN instead of `*`:

```json
{
  "Effect": "Deny",
  "Action": [
    "aws-external-anthropic:CreateBatchInference",
    "aws-external-anthropic:CreateFile"
  ],
  "Resource": "arn:aws:aws-external-anthropic:us-west-2:123456789012:workspace/wrkspc_01AbCdEf23GhIj"
}
```

He substitutes the storefront workspace's region, account ID and `wrkspc_...` ID, which is the value also sent in the `anthropic-workspace-id` header. The statement blocks only the creation of batches and files; other file and batch actions are not denied. It grants nothing by itself, so it must be attached next to an Allow policy.